**Why does every feature in the rfq-to-quote review list come with a drawing view and zone attached? It seems like a lot of detail.**

The references let the estimator check the list quickly. At Gate 3, the checkpoint where an estimator confirms the internal model before hours are derived, the rfq-to-quote skill in Claude for Manufacturing shows every modelled feature with its dimension and its source. The source is either the view and zone of the drawing where the dimension was read, or the general note that was applied to the feature. The skill's stated reason is practical: a feature list with no sources asks the estimator to re-read the drawing in order to check it.